**Does a hidden Encryption keys section prove CMEK is off for us?**

*I see no Encryption keys section anywhere in the Claude Console, so I told my manager we don't have the feature. Was I right?*

Possibly, but that's only one of three explanations. Start with the one you can test yourself: open the Data retention page and select **Organization** from the dropdown menu at the top. If the **Encryption keys** section shows up, that was all. If it's still missing, two causes remain. Either your role doesn't include the section, or customer-managed encryption keys (CMEK) aren't turned on for your organization. Only that last cause matches what you told your manager, and your Anthropic account team is who turns CMEK on.